Preparing for an earnings or macro event, keeping a company research package current, or converting new evidence into financial scenarios are multi-step jobs that Balyasny Asset Management can hand to agents running in parallel for hours or days. Each run moves from planning to analysis on approved internal systems, includes checks on intermediate outputs, and ends with a research artifact, model or decision-support package for human review. Chat, by contrast, helps people take in and synthesize information. In September 2026, Charlie Flanagan named the platform that goes beyond chat as BAMAgent.